**What mechanism does Anthropic's brand styling skill use to set colors? I want to know whether they'll come out exact on other machines.**

The brand-guidelines skill in Anthropic's anthropics/skills GitHub repository specifies colors as RGB (red, green, blue) values and applies them through the `RGBColor` class of python-pptx. The skill gives "precise brand matching" as the reason for using RGB values. On your question about other machines, its claim is that the approach "Maintains color fidelity across different systems". The values being matched are Anthropic's brand colors, such as Dark `#141413` for primary text and Orange `#d97757` for the primary accent.